Prepaid credits fund each job on a game-localization service, which must reserve enough of them before sending a dialogue file to Claude. The developer needs a dollar amount ahead of the call.

The input side can be worked out on the Claude API: count the tokens, then multiply by the model's per-token input price. For `claude-opus-5-6`, $4 per 1M tokens is 0.000004 per token. In the Python SDK:

```python
count_response = client.messages.count_tokens(
    model="claude-opus-5-6",
    messages=messages,
    system=system
)

estimated_input_cost = count_response.input_tokens * 0.000004
print(f"Estimated input cost: ${estimated_input_cost:.4f}")
```

Two limits apply. The multiplier belongs to that model's price, so moving to `claude-sonnet-5-6` at $2.00 per 1M input tokens requires a new one. The result also leaves out output tokens, which cost $20.00 per 1M on `claude-opus-5-6`, so the service must reserve extra for the translated text.